SEP-2207, a Model Context Protocol (MCP) proposal created on 2026-02-04, lists inconsistent Authorization Servers among the problems it set out to address. When processing an authorization code grant, different Authorization Servers may behave differently in issuing refresh tokens to different clients. The variation is most likely when the client does not specify `refresh_token` as a grant type or does not request `offline_access`, the scope for explicitly asking for a refresh token. The proposal is Final and preserved as history, and the current MCP specification sets the requirements.